**Matching a setup to a Claude Code credential type**

Teams reach Claude in different ways, and each way has a matching credential. Someone with a claude.ai account uses claude.ai credentials, and Claude API credentials are accepted as well. Cloud setups are covered by Bedrock Auth, Vertex Auth, and Microsoft Foundry Auth. An organization running a self-hosted Claude apps gateway relies on that gateway's session tokens. Anthropic profile credentials and Workload Identity Federation credentials complete the set of authentication types that Claude Code supports.